**Five mistaken beliefs about workspace rate limits on Claude Platform**

The Rate Limits API, part of the Admin API, lets a Claude Console organization read and change workspace limits. An override is a value stored on a workspace in place of the organization's value. Each belief below is false.

*"A successful update is enforced at once."* A change takes effect within about an hour. Until then, the workspace's requests remain limited by the previous values. On Claude Platform on AWS, setting workspace rate limits is not available at all.

*"An update must restate every limit, or the omitted ones are lost."* The update is partial. Limiter types that the `limits` array does not name keep their current values. Sending `null` for a type that has no override is harmless, because it changes nothing.

*"Limits can be changed for one model."* An update targets a rate limit group. A group named Claude Opus 5.5 whose `models` list holds `claude-opus-5-5` and `claude-opus-5-6` covers both models, so updating it affects Claude Opus 5.6 too.

*"An empty `limits` array in the update response signals a failure."* The response lists only the overrides that remain on the group. Cleared types are missing from it, and the array is empty when none remain. The response includes the request's changes even when a list request sent right afterward does not show them yet.

*"A workspace listing never shows groups that the workspace leaves alone."* With `include_inherited=true`, it returns every group that applies to the workspace and has an organization-level value, whether overridden or not. One example is a `batch` group with `models: null` and an inherited `enqueued_batch_requests` limit. A model group applies once the workspace can access at least one of its models.